**Keeping a tool's schema beside the code that runs it**

In a hand-written Claude API agent, a tool's `input_schema` lives in a `tools` list while its logic lives in a separate function. The Anthropic Python SDK offers a way to hold both together: write an ordinary function, and let the SDK derive the input schema from its signature. The decorated function can then go straight to the beta tool runner, `client.beta.messages.tool_runner()`. The decorator that does this is written `@beta_tool`, and one import line supplies it:

```python
from anthropic import beta_tool
```